`/remote-control` (or `/rc`), typed in the prompt box of the Claude Code VS Code extension, turns on Remote Control, which makes the local session usable from claude.ai/code or the Claude mobile app. A **Remote Control** indicator appears in the prompt box footer, and once the session connects you can click it to go directly to the session. Claude Code also posts the session URL in the conversation. Running the command again disconnects. Unlike the CLI, this command takes no name argument and shows no QR code; the title comes from your conversation history or first prompt.